**Design note: showing sources in a document Q&A interface**

*Context.* The application answers questions about a set of plain text articles through the Claude API, using `claude-sonnet-5-5`. Users should be able to see what each answer rests on.

*Decision.* Use the Claude API citations feature, which returns structured citation data with the answer, instead of prompting Claude to mark its own sources.

*Reasons.* First, the feature will not return citations to documents or locations that were not provided as valid sources, so a reference in the interface corresponds to material that the application supplied. Second, the Claude Cookbook's Citations notebook reports that testing found better recall and better precision from the feature than from prompt-based citation techniques.

*Data available to the interface.* Each citation object offers three fields that this design relies on:

- `type` identifies the citation format, and it is `char_location` for a plain text document.
- `cited_text` holds the passage taken from the document.
- `document_title` gives the title of the cited document.

*Display options.* The structured data supports several kinds of interface. It can show users exactly where information comes from, link directly to source documents, highlight cited text in context, and build trust through transparent sourcing.

*Chosen display.* The first version follows the style of an academic paper. Numbered markers appear in the answer, as in "The answer [1] includes this fact [2]", and a numbered reference list beneath it gives each cited text with its source document. The reference list is built from `cited_text` and `document_title`.